A missing tool span in an OpenTelemetry trace of Managed Agents calls for one check first: what ran the tool? If the API ran it, the coverage comes from API tracing. If it ran in the session tool runner of the Python, TypeScript, or Go Anthropic SDK, or in the environment worker that those SDKs provide for a self-hosted sandbox, the feature responsible is SDK tracing. For the worker, SDK tracing has to be set up in the process that runs it, and the sandbox needs network access to your observability platform or OpenTelemetry Collector.